**Q: I logged the outgoing request from the Claude Python SDK, and the length limits on my Pydantic fields are gone from the schema. Bug?**

That is intended. Claude structured outputs don't support constraints such as `minLength`, `maxLength`, `minimum` or `maximum`. When a Pydantic model contains one, the Python SDK removes it from the schema it sends to the API and validates it client-side instead. The TypeScript SDK treats Zod schemas the same way.

The handling is limited to Pydantic models and Zod schemas. A raw JSON schema that you pass in `output_config` goes out unchanged, so if you hand-write one, leave the unsupported constraints out yourself and check those rules in your code.